**Questions and answers: from ticker to transcript quotes**

These answers cover Phases 1 and 2 of `earnings-preview-single`, the skill in the S&P Global plugin (anthropics/financial-services repository) that guides Claude through a one-company earnings preview.

**What input starts the run?**
One company ticker, parsed from `$ARGUMENTS` with whitespace stripped. Claude then runs `mkdir -p /tmp/earnings-preview` and establishes the current reporting period with `get_latest()`.

**Which calls build the company profile?**
Market cap and industry come from `get_info_from_identifiers`, and the business description comes from `get_company_summary_from_identifiers`.

**Why are there two earnings lookups?**
They point in different directions. In Phase 1, `get_next_earnings_from_identifiers` supplies the date and fiscal quarter name of the upcoming earnings. In Phase 2, `get_latest_earnings_from_identifiers` supplies the `key_dev_id`, an identifier for the most recent completed earnings call. That identifier is passed to `get_transcript_from_key_dev_id` to retrieve the transcript.

**Can the transcript analysis be skipped or postponed?**
No. The skill marks Phase 2 as mandatory and requires it to be finished before report writing begins.

**When are the transcript notes saved?**
Claude is told to write `/tmp/earnings-preview/transcript-extracts.txt` straight away, while the transcript is still in context.

**How are quotes stored?**
The file starts with the call name, `key_dev_id`, call date and fiscal quarter. Its template then offers four quote slots, numbered 1 to 4, in this shape:

```
QUOTE_1: "[exact text from transcript]"
SPEAKER_1: [Name], [Title]
CONTEXT_1: [1 sentence on where this appeared — prepared remarks or Q&A]
```

Each quote is copy-pasted exactly and never paraphrased.